A platform engineer timed his multi-turn agent from start to finish on each task and noticed that durations grew whenever more jobs ran at once. The eval-audit-and-sweep skill's sweep guide ("Picking the Right Model" workshop) explains the effect: wall-clock time also captures retry backoff, user-simulator turns and tool execution, so it is sensitive to how much parallelism the run was under. The guide prefers `agent_generation_seconds`, the sum of the agent's per-turn model generation time. For each pair of cell (one model-and-setting combination) and example, it captures at minimum:

- `passed`, a boolean from the judge
- `input_tokens` and `output_tokens`, summed across all turns if the task is agentic
- `agent_generation_seconds`